Rewriting a cinema chain's operations tool from Ruby to Go, a developer reaches the line that ends a showtime-planning job and finds that the old spelling won't compile. The jobs are Claude Managed Agents sessions (beta) on self-hosted workers, and the line asks a worker to shut one session down. Every SDK wraps the same endpoint, `POST /v1/environments/{environment_id}/work/{work_id}/stop`, in its own naming style:

| Language | Stop call |
| --- | --- |
| Python, TypeScript, Ruby | `client.beta.environments.work.stop()` |
| Go, C# | `client.Beta.Environments.Work.Stop()` |
| Java, Rust | `client.beta().environments().work().stop()` |
| PHP | `$client->beta->environments->work->stop()` |
| CLI | `ant beta:environments:work stop` |

For this port, the lowercase Ruby chain becomes the capitalized Go chain. The behavior carries over unchanged: by default the work item goes to `stopping`, then to `stopped` once the worker confirms. The tool should stay off the worker host and authenticate with the organization API key.